**How can I see how many tokens a Skills request used?**

*Question:* So I got Claude to generate a dashboard workbook with the Excel skill, which was fun, and now I'm curious how many tokens that run took. Where do I find the count in Python?

*Answer:* Look at the `usage` object on the response. The Claude Cookbook notebook "Claude Skills for financial applications" (October 15, 2025) reads `response.usage.input_tokens` and `response.usage.output_tokens`, where `response` is the value returned by the beta call `client.beta.messages.create` in the Anthropic Python SDK:

```python
print(
    f"Token Usage: {response.usage.input_tokens} in, "
    f"{response.usage.output_tokens} out"
)
```

The notebook's helper function, `create_skills_message`, prints these two numbers after a request when its `show_token_usage` argument is true, and that argument defaults to `True`.